A journalist who knows a little Python wants a small program that searches the web on a topic and pulls the findings together, without writing hundreds of lines first.

Recipe 00 of the Claude Agent SDK cookbook in Anthropic's claude-cookbooks repository, "The One-Liner Research Agent", builds a research agent in just a few lines of code and shows autonomous information gathering and synthesis. The notebook, `00_The_one_liner_research_agent.ipynb`, introduces basic agent loops with `query()` and async iteration. It uses the WebSearch tool for autonomous research and the Read tool for multimodal capabilities. When she wants to ask follow-up questions, the recipe's coverage of conversation context management with `ClaudeSDKClient` is the relevant part, and its section on system prompts shows how to specialize the agent. The companion code is in `research_agent/`.